**Do streamed browser arguments need to be pieced together?**

No assembly of fragments is needed. In a streamed Claude API response, the arguments for each browser call, for example `{ "text": "install" }` for `type`, show up all at once. Seeing a finished set of arguments is not the cue to act, though: hold off until the assistant turn has ended, then execute the whole batch of calls. This applies to the browser use tool (`browser_toolset_20260801`), where every member's `input` is delivered as one complete `input_json_delta`.